In mid-September 2026, a finance lead was asked whether a trial of an AI teammate in Slack could start without much new budget. He went looking for any introductory offer and its conditions.

Anthropic's September 14, 2026 article on healthcare organizations described a credit for Claude Tag (beta), the product that brings Claude into Slack. Enterprise organizations that activated Claude Tag and linked it to GitHub received $25,000 in Claude Tag credit. For Team organizations with 10+ seats, the amount was $2,500. The article noted that these credits expired October 1, 2026. To judge the offer, he needed to know his organization's plan, its seat count if it was on Team, whether GitHub would be linked, and how much of the trial would fall before October 1.